**Decision guide: when The Economist - Graphs fits a task**

The Claude marketplace on claude.com includes a plugin called The Economist - Graphs, presented with the tagline "Polls, charts & insights". The checks below, all based on claims in the plugin's own listing, help to decide whether it suits a given piece of work.

**Is the data you need in The Economist's Trump tracker?** That tracker is what the plugin is said to draw on. It retrieves the tracker's data and visualises it. The listing shows a single tool, `economist_trump_approval_tracker`, and mentions no other dataset.

**Do you want current numbers?** Returning the latest figures is one of the tool's stated functions, so a request for the most recent reading matches its description.

**Are you after change over time?** Trend analysis is offered with a limit. The tool analyses trends only where time-series data are available, that is, where the figures form a sequence across dates.

**Does the work call for a demographic split?** Four breakdowns are named:

- age
- education
- race
- sex

A comparison between education groups, or between age groups, therefore falls within what the listing describes. A split by any other characteristic is not among those it names.

**Would a visual help?** Visualisation is part of the plugin's stated purpose, alongside retrieval, and "charts" appears in its tagline.